Wanting a crisp logo, Omar embedded three large versions of his fitness studio's emblem in his server's identity details. Claude displays none of them for his class-booking view.

That view is an MCP App, an interactive interface inside a Claude conversation, and its declared icon has size limits. The icon should be 64 to 128 px and under 10 KB, and `serverInfo`, the object that carries the `icons` list, should declare one inline icon. The whole `serverInfo` object, icons included, can take about 16,000 characters of JSON. Beyond that, Claude drops all of it, so an oversized image costs more than the image itself.

Omar removes two entries, resizes the remaining emblem to 128 px, compresses it below 10 KB, and checks that the serialized `serverInfo` stays under about 16,000 characters. Declared icons still aren't available in every organization or conversation.